Between the fingerprint comparison and the next check there is a pause in the Claude Enterprise MCP tunnel repair that adopts a certificate authority (CA) added by setup. What ends the pause depends on the deployment. Under Docker Compose, the new server certificate must be on every added host. Under Helm, the last old pod must have gone. Even with matching fingerprints, hold off until then before you test the tunnel with a tool call.